Before writing code that sends mail or runs a plugin inside Zoom Mail, a developer needs an account that qualifies. The bar, as stated in `zmail-sdk.md` from the Zoom plugin in the anthropics/knowledge-work-plugins repository, has two parts: the plan has to be at the Pro tier or above, and Zoom Mail has to be present on it. That reference records the condition in its list of limitations as the account requirement, worded "Zoom Workplace Pro+ with Zoom Mail".